One config file at a public-library catalog vendor applies the same "cheap mode" to every model that its code-scanning agent might use. That shared switch hides a large difference between models.

The switch corresponds to effort, the Claude Platform setting that trades cost for intelligence, and Anthropic's defect-search benchmark on Claude Managed Agents showed that its effect depends on the model. Claude Fable 5.1 alone hardly moved: it scored 1.8 points lower at `low` than at `high` (95% interval 0.8 to 2.8). Claude Opus 5.5 alone went from mean F1 0.850 at `high` to 0.827 at `medium`, then fell to 0.489 at `low`.

Cost differs across models too. Claude Fable 5.1 at `high` scored 2.0 points above Claude Opus 5.5 at `medium`, at $716 USD per run against $200 USD. The vendor should set effort per model and measure each level before shipping it.